A backend developer running an old checkout of Anthropic's browser automation example sees it throw an error about a missing attribute when the browser tool tidies up after itself. The changelog of the browser-use-demo, in the anthropics/claude-quickstarts GitHub repository, records a fix for this dated 10/6/25.

In `browser_use_demo/tools/browser.py`, the `cdp_url` attribute was not being initialized in the `__init__` method, the Python constructor that sets up a new object. Without that initialization, the cleanup method could raise an AttributeError, which Python raises when code reads an attribute that an object does not have. The fix added the missing `cdp_url` initialization to `__init__` to prevent that error. The developer can confirm whether his copy has the fix by checking that `__init__` sets `cdp_url`.